**Worked Example: Starting Small With a Commercial Loan Application**

Anthropic's financial services guide to building autonomous AI agents gives a rule for adoption: start small. Its sequence is to pick one specific pain point, prove the value, and then expand. The steps below apply that sequence to the commercial loan application, which the guide uses as its own illustration of manual work.

**Step 1: Recognise the gap.** Chapter 02 of the guide, "Why financial services institutions need AI agents (now)", argues that most financial services teams are swamped by manual work while customer expectations climb, and that the shortfall between what they must deliver and what their tools permit keeps growing.

**Step 2: Pick one pain point.** A lending team takes its most recent commercial loan application and asks the guide's two questions. How many systems did it touch? How many people had to move data between them by hand? The guide says each of those handoffs costs hours, lets errors in, and frustrates the team and its customers alike.

**Step 3: Consider the scale.** One application's delays look modest, but the guide asks readers to multiply them across thousands of transactions. At that volume, it says, preventable costs reach millions, and employees who could be doing more valuable work burn out.

**Step 4: Prove the value.** The team deploys an agent against this single problem and shows that it helps before attempting anything wider.

**Step 5: Expand.** Only after that result does the scope grow. According to the guide, the teams that see real results are those building confidence through targeted wins, and they do not try to transform everything overnight.